**Q: I'm new to the Claude Agent SDK. I registered a few hundred tools and assumed naming was cosmetic, since the agent sees them all anyway. Is that right?**

Not when tool search is active. Tool search is the SDK feature that withholds tool definitions from the context window and lets the agent look tools up when a task needs them. It is on by default, with exceptions such as unsupported models and Microsoft Foundry deployments hosted on Azure, where definitions load upfront.

The agent's search queries are matched against two things: each tool's name and each tool's description. The words you put there influence whether a tool turns up at all. This applies in both TypeScript and Python, and to tools from remote MCP servers as well as custom SDK MCP servers.